Commercial Legal is a plugin listed in the Claude marketplace on claude.com. It reviews three kinds of contract: vendor agreements, NDAs (non-disclosure agreements) and SaaS subscriptions. Each review measures the contract against the team's own playbook, meaning its set of positions on contract clauses. That playbook can be a sales-side one or a purchasing-side one, so the plugin covers teams on either side of a deal.